A travel-planning assistant starts an itinerary search that takes minutes. A traveler types a question in the meantime, and the developer wants it answered before the search ends.

Async tools on the Claude Messages API cover this. The application answered the slow call with a `tool_result` whose `status` is `"running"`, and it is now holding Claude's `wait` call, meaning leaving it unanswered. When the user writes, stop holding, answer `wait`, and put the user's text last in that message, after any late results. If a call stays running, Anthropic recommends adding a space and then this text to the end of the answer's `content`:

```text
If a message from the user follows that you have not answered and it needs a tool call, make that call now. Otherwise write your reply in a response with no call, even if you can only say that the work is still running. Do not call wait in that response.
```